A failed unlink should be reported without copying the whole response body into logs. Python code that posts to `https://auth.claude.com/v1/oauth/revoke` with `httpx`, to end a user's sign-in connection in the beta for signing in with Claude, can raise just the status code and the `error` value, falling back to an empty string when the body isn't JSON or `error` isn't a string. The request's client assertion comes from `Path(os.environ["CLIENT_ASSERTION_FILE"]).read_text().strip()`. The check that picks between the failure path and reading `revoked_connection_ids` is `response.is_success`.

```python
# response is the result of httpx.post to the revocation endpoint
if not response.is_success:
    try:
        error = response.json().get("error")
    except ValueError:
        error = None
    code = error if isinstance(error, str) else ""
    raise RuntimeError(f"Revoke failed: {response.status_code} {code}")

print(response.json()["revoked_connection_ids"])
```